**Production identity for merchant-mcp-server**

The merchant-mcp-server README in Anthropic's anthropics/commerce-agents repository describes how a production server handles identity. It derives both the merchant and the operator from the authenticated request, builds a `MerchantSessionContext` per connection from them, and keys the executor, the ledger and memory by that identity. Neither value is ever a tool argument. The README also says to put the server behind HTTPS with a credential registered in a Managed Agents vault.